Ingrid has gone through the **Connection** page twice, looking for the option a friend at another company used to stop terminals from saving a refresh token. Her friend's setup is a gateway; Ingrid's shipping firm uses in-app Entra ID sign-in.

That difference explains why she finds nothing. Her firm manages Claude Code in the terminal from the Enterprise Admin Console and has turned on **Allow Claude Code to sign in with the browser instead of the Entra broker**, because Claude Code can't use the operating system's Microsoft sign-in component. With in-app Entra ID sign-in, the scopes are fixed and include `offline_access`, so Claude Code stores the refresh token that Entra returns, and no field changes this. What remains possible is cleanup: a developer can delete the stored sign-in with `claude auth logout`, and revoking sessions in Entra stops stored tokens from working.